Midway through an evening of work, a podcast producer on Claude Pro sends a request and gets an error where the answer should be. The message reads "Output blocked by content filtering policy." He retries, restarts his browser and checks his internet connection, assuming something broke on his end.

This is an error that Claude users can receive, and Anthropic has published an explanation of it. It is in the Anthropic Privacy Center at privacy.claude.com, in the Consumers collection for the Claude Free, Pro and Max plans. The article is titled "Why am I receiving an 'Output blocked by content filtering policy' error?" Since the title quotes the error text exactly, he can match the message on his screen against the list of articles in the collection.